An agent that should gain or lose a tool halfway through its task needs preparation at creation time. Build Claude's beta tool runner, the SDK's automatic tool loop, with the `inline-tools-2026-09-15` beta. Confirm that your platform accepts that beta and that the model supports mid-conversation system messages and tool changes. The change itself is a call to `add_tools()` or `remove_tools()`, written `addTools()`/`removeTools()` in TypeScript and PHP, `addTool()`/`removeTool()` in Java, and `AddTools()`/`RemoveTools()` in C# and Go.